A chat backend in TypeScript takes a follow-up question for a Claude Managed Agents session (beta) that answered an earlier question an hour ago. The backend has to deliver the new `user.message` before it launches its tool-handling code. The reason is that this code inspects the history first and quits immediately when the most recent turn has finished. The behavior belongs to the reference custom tool loop, the reconnect-safe and restart-safe client pattern for custom tools. The simpler streaming loop works the other way around: there the stream is opened before the message is sent.